**Q: I'm a solo founder and honestly happy in a terminal. I figure I don't need to build any UI after launch-your-agent finishes. Is that a fair reading?**

It is. Anthropic's launch-your-agent skill for Claude Code treats terminal-only use, meaning the scripts, `ant` and the Console, as legitimate and complete for a solo founder. What the skill builds on Claude Managed Agents is the worker agent. How you or your users talk to it afterwards is a separate, deliberate choice, captured in interview question Q8 (who uses the agent, and where) and written into NEXT-DIRECTIONS, the version plan. The three options are terminal-only, an internal surface, or a productized interface.